**Q: Our reviewers are slow. I left Claude Code running with `/steward` on my pull request, and about a week later it said `the watch reached its time limit`. Did I do something wrong?**

You didn't. A watch, the ongoing work Claude does on a pull request after `/ship`'s review or when you type `/steward`, doesn't run forever. It ends after roughly seven days, and `the watch reached its time limit` is the reason that the `Stopped watching` line shows in that case. If your pull request is still open and you want Claude to keep following it, look at that line: when it includes a command, typing it starts the watch again.